**Q: My chart tool produces images, and I've been attaching them in a separate plain user message. I figured the server could prune those later. Can it?**

It can't. The Claude API has no server-side way to prune an image sitting in a plain user turn. Removing it yourself is a client edit, which on models with preserved thinking invalidates the thinking blocks that came after it.

Return the image inside the `tool_result` of the tool that generated or fetched it. Server-side context editing can clear old tool results, and that clearing does not count as an edit. This placement ranks second among image strategies under preserved thinking. First place goes to downscaling at ingestion so that every image can stay in the history.